On Claude Platform on AWS, preserved thinking is available for Claude Fable 5.2, Claude Fable 5.1, Claude Opus 5.6, Claude Opus 5.5, Claude Sonnet 5.6, Claude Sonnet 5.5, and Claude Haiku 5.5. These seven models have it in the Messages API and in Managed Agents, with no difference between the two. For each one, preserved thinking determines whether a thinking block that your code returns from an earlier turn can be used in the new request.